**GPLv3 section 6 and option 6(a): Conveying Non-Source Forms**

Section 6 of the GNU General Public License v3.0 permits conveying a covered work in object code form, meaning any non-source form, under the terms of sections 4 and 5. The condition is that the machine-readable Corresponding Source, the code needed to generate, install, run and modify the work, is also conveyed under the license in one of the listed ways. Option 6(a) is to ship the object code in a physical product accompanied by the Corresponding Source on a durable physical medium customarily used for software interchange. THIRD_PARTY_NOTICES.md in anthropics/skills reproduces this license for FFmpeg 7.0.2.